Knowing in advance that the classifier is the part of a Claude app to measure saves a step. The developer can name it when invoking the command, and that text is taken as the reply to the opening question, which asks what they want to measure. The command is `/claude-api build-eval` from the `claude-api` skill, and it proceeds as an interview that leads to a runnable eval.